**Checking what the Anthropic Ruby SDK actually sends**

To prove that request-shaping code in the Anthropic Ruby SDK sends the right thing, a test inspects the exact request on the wire. One route captures it with `request_options: {middleware: ->(req, nxt) { … }}`. The other uses WebMock's `assert_requested(…) { |req| … }`, with a caveat: the suite loads plain `webmock`, so that call by itself fails to satisfy `prove_it!` (the rule that each test asserts something) and needs a genuine `assert_*` beside it. For streaming, the repository's CLAUDE.md prescribes literal SSE bytes as input and a check on `accumulated_message`.